Keeping customer replies current with Anthropic's product changes is handled, in Jared Sires's email tool, by web search over the company's public documentation, so an update appears in the next draft. Further context comes from a shared Google Drive folder and other third-party tools, and the drafts follow Sires's own writing style. Claude Code wrote nearly all of the roughly 4,300 lines of code behind it. Anthropic's article of June 5, 2026 gives the tool's name as CLAFTS, short for Claude Drafts.